Server-side fallback and client-side fallback are two ways to retry a Claude request that a safety classifier has refused, which can happen on some models. With server-side fallback, the Claude API retries the refused request on a fallback model inside the same call and returns one response. Client-side fallback is a middleware in the Anthropic SDKs that retries the request on the fallback models you list.